**Filling the window or keeping the whole picture in Zoom Video SDK rendering**

An app that wants video to fill its window has two choices when the Zoom Video SDK renders for it on Windows: a fill that may crop edges (`ZoomVideoSDKVideoAspect_FullFilled`) or a smart crop (`ZoomVideoSDKVideoAspect_PanAndScan`). An app that wants nothing cut off can use letterbox/pillarbox with no cropping (`ZoomVideoSDKVideoAspect_Original`) or the full video with black bars (`ZoomVideoSDKVideoAspect_LetterBox`). The chosen value goes into the Canvas API call below, according to the Zoom plugin, a partner-built plugin in Anthropic's knowledge-work-plugins GitHub repository.

```cpp
canvas->subscribeWithView(hwnd, ZoomVideoSDKVideoAspect_LetterBox, ZoomVideoSDKResolution_Auto);
```